The Claude API's beta Archive Federation Issuer endpoint (`POST /v1/organizations/federation_issuers/{federation_issuer_id}/archive`) answers a successful call with status 200 and a JSON object whose `type` is `"federation_issuer"`. The object describes the registered external OIDC identity provider. It includes `id`, `name` and `issuer_url`; `archived_at` and `archived_by_actor_id`; `created_at` and `created_by_actor_id`; `updated_at` and `updated_by_actor_id`; and also `check_jti`, `max_jwt_lifetime_seconds`, `jwks`, `jwks_polling_disabled_at` and `poll_status`.